**Q: Reviewing a pull request that adds Claude in Microsoft Foundry to a Java service. How many Maven dependencies should I expect to see?**

Two from Anthropic, plus a third if the service authenticates with Microsoft Entra ID. Both Anthropic artifacts share the groupId `com.anthropic`, and Anthropic's example pins both to 3.27.0:

```xml
<dependency>
    <groupId>com.anthropic</groupId>
    <artifactId>anthropic-java</artifactId>
    <version>3.27.0</version>
</dependency>
<dependency>
    <groupId>com.anthropic</groupId>
    <artifactId>anthropic-java-foundry</artifactId>
    <version>3.27.0</version>
</dependency>
```

A pull request with only `anthropic-java` or only `anthropic-java-foundry` is missing half of the pair. For Entra ID, look for the Azure Identity library, `com.azure:azure-identity`, as well. It follows its own versioning, so use the latest version on Maven Central.